Listing a whole history is unnecessary when you care about just one scheduled attempt. Say Claude Managed Agents (beta) has notified your server about a run and you want its session ID or error. Take `data.id` from the `deployment_run` webhook event, since that field holds the run's identifier, and place it in the path of `GET /v1/deployment_runs/{deployment_run_id}` to fetch the deployment run created by the scheduled deployment.